**How do I delete an agent in Claude Managed Agents? I can't find the method.**

There isn't one. In the Managed Agents API (beta), two resources have no `delete` method: Agents, which are saved agent configurations, and Session Threads. The only removal operation for either is `archive`.

In the Python and TypeScript SDKs, the methods are `client.beta.agents.archive` and `client.beta.sessions.threads.archive`. The Go SDK names them `client.Beta.Agents.Archive` and `client.Beta.Sessions.Threads.Archive`. Over HTTP, an agent is archived with:

```
POST /v1/agents/{agent_id}/archive
```

Check the agent ID before you send that request, because archiving an agent is permanent.